A university's infrastructure administrator looks after servers whose tooling has not been upgraded in a while. Before she starts managing the department's Anthropic organization as code, she wants to know whether the Terraform release already installed is new enough.

The Anthropic Terraform provider has two version thresholds. It requires Terraform 1.0 or later. To set write-only secrets, it requires Terraform 1.11 or later.

Her decision follows from what the configuration does. A release older than 1.0 does not meet the provider's requirement and has to be upgraded. A release from 1.0 up to but not including 1.11 meets the basic requirement, but it is too old for setting write-only secrets. With Terraform 1.11 or later, both conditions are satisfied. The provider's README links to HashiCorp's install page at developer.hashicorp.com/terraform/install for getting Terraform.